After filming a panel discussion with several cameras and a separate sound recorder, an event videographer faces the chore of lining everything up and sorting the clips before any storytelling can start. Eddie AI, a plugin in the Claude marketplace, claims to cover that preparation. Its listing puts it this way: "Multicam? Synced. Separate audio? Handled. A-roll and B-roll? Logged." Multicam means footage of the same moment from more than one camera, A-roll is the main footage such as the speakers, and B-roll is the supporting shots. By the listing's account, Eddie syncs the camera angles, handles the separately recorded audio and logs both kinds of footage. The videographer uploads the material to Eddie and gives Claude the project link.